**A teammate said our Claude agent should use "threshold compaction." What is that, in plain terms?**

It's Claude Platform's automatic form of compaction, where compaction means replacing older conversation content with a summary. You attach a token threshold to the normal Messages API requests you already send. Once the input tokens reach that number, the API writes a summary of the older context partway through that same request and then carries on with the response. Your code never has to pick the moment.

The feature is in beta and needs the `compact-2026-01-12` beta header. You enable it with a `compact_20260112` edit in `context_management.edits`, and if you don't set your own trigger, it fires at 150,000 input tokens.